**Q: I'm trying to reference `BetaRequestMcpServerUrlDefinition` and a compaction config in C#, and my usual messages import doesn't contain them. What should I add?**

Add the beta messages namespace. In the Anthropic C# SDK for the Claude API, `Anthropic.Models.Beta.Messages` holds the types for beta endpoints: `BetaRequestMcpServerUrlDefinition`, the context-editing and compaction configs, `BetaMessage`, the `BetaTool*` classes, and beta versions of `MessageCreateParams` and `Speed`. Shared beta constants are one level up, in `Anthropic.Models.Beta`.

```csharp
using Anthropic.Models.Beta.Messages; // beta-endpoint types
using Anthropic.Models.Beta;          // shared beta constants
```

The types in `Anthropic.Models.Beta.Messages` go with `client.Beta.Messages.*` calls. Your usual import, `Anthropic.Models.Messages`, covers only the non-beta types.